**TCP keep-alive for Claude API calls: do I configure it, or is it handled for me?**

That depends on how you connect. The Anthropic SDK sets a socket option for TCP keep-alive on its own, so SDK users already have it. If you are building a direct integration with the Claude API, without the SDK, setting a TCP socket keep-alive is up to you.

The setting targets idle connection timeouts, where a network drops a connection that has been quiet for a while and the request fails or times out with no response from Anthropic. Keep-alive can reduce the impact of those timeouts on some networks, which is not a guarantee for all of them. For long-running requests, especially past 10 minutes, consider the streaming Messages API or the Message Batches API.